On a marina operator's sprint board sat a ticket: "Build a second listener for review results." The app already followed an agent compiling the seasonal berth-allocation plan, and the team assumed that grading news would arrive through some other channel.

No second listener is needed. In Claude Managed Agents (beta), an outcome is a task with a rubric that a separate grader scores after each iteration. The grader's events, `span.outcome_evaluation_start`, `span.outcome_evaluation_ongoing` and `span.outcome_evaluation_end`, appear on the session's standard event stream alongside the usual `agent.*` and `session.*` events. A client reads them with `sessions.events.stream` or with `sessions.events.list`, so the existing handler only needs branches for the three extra types.

Outcomes need no additional header either. The SDK sets the `managed-agents-2026-04-01` beta header automatically on all `client.beta.sessions.*` calls.